BEES (Benevolence Enhancing Expert System), Brian Impact Foundation's platform for finding and assessing fellowship candidates, works in stages, as Anthropic's case study describes it. It first gathers diverse types of data related to social problems and innovation from the open web. The raw data goes to Claude, which extracts potential candidate information, summarizes the contents, and analyzes the quality, structure, and type of the data. Claude then takes the information that meets a certain quality threshold and organizes it based on the criteria the foundation uses to assess applicants.